Limited English proficiency is not allowed as a listed reason for making someone ineligible for a trial whose protocol follows the NIH-FDA template. Writers may consider many other exclusion criteria, such as pre-existing conditions or known allergies, but this one cannot be used. The rule appears in Section 5.2 Exclusion Criteria of the NIH-FDA clinical trial protocol template for Phase 2 and 3 trials, a file that ships with the clinical-trial-protocol skill in Anthropic's anthropics/healthcare repository.